# Troubleshooting: a Claude scheduled task hasn't moved to the cloud

**Symptom.** A scheduled task in Claude Cowork (recurring work that Claude runs on a schedule) is still saved on your computer.

**How a move normally happens.** Claude Desktop can transfer a locally saved task to the cloud on its own while the app is open. You can also do it yourself: open the task's menu and select **Move to cloud**.

**Cause 1: the task is a kind that stays put.** Examples are tasks that run more than once an hour and tasks that use a project saved on your computer.

**Cause 2: organization settings.** On a Team or Enterprise plan, ask an admin to confirm that **Scheduled tasks** is enabled, plus either **Chat and Cowork unified** or **Cowork in the cloud**. If you hold a custom role, it needs that same access.

**Related symptom: it moved but still needs the computer.** This is expected for any task that uses a folder.

**Related symptom: an older task stopped running.** Legacy tasks made in Dispatch that remain on your computer stop once Dispatch turns off for your account. Those already in the cloud continue, so look through your scheduled tasks before recreating one.

**Warning.** Moving changes what runs may do to your files. Whatever permission mode the task has, its runs can then read and change files in the task's folders, and run commands on them, with no approval from anyone. Deleting files in those folders happens only after a person approves.